The first-run plan of `ant apply` (`ant` CLI 1.30.0 or later) opens by noting that the lockfile is missing, then names where the Claude API resources will be created:

```text
First apply  ./claude-lock.json does not exist yet and will be created

Resources will be created with
  credentials   API key (ANTHROPIC_API_KEY)
  host          api.anthropic.com
  organization  1b0c2a4d-6c1f-4f0e-9a57-2e8d1c3b4a5f
  workspace     wrkspc_01JwQvzr7rXLA5AGx3HKfFUJ
```

Once you approve, the command reports a status for each file together with the new resource ID, such as `agent_011CYm1BLqPXpQRk5khsSXrs`, and saves the state to `./claude-lock.json`.